Agent setup is the area of Claude Managed Agents concerned with an agent's lifecycle and its parameters. The lifecycle begins with create and goes on to update, list-versions and archive. List-versions is on that list because agents have versions that can be listed. This lifecycle belongs to the agent itself and is distinct from the session lifecycle, which is described in terms of status transitions.